**Access to self-hosted Claude Managed Agents**

Self-hosted Claude Managed Agents is available by request, and the request goes to your Anthropic account team. Access is held by a Claude Console organization. A person who belongs to an organization that already has access signs in to the Claude Console at https://platform.claude.com and switches to that organization.